Four agents cooperate on each estimate in a home-renovation app, covering plumbing, electrical, materials, and scheduling. One estimate took far longer than usual, and the developer has been sorting timestamps by hand to work out which agent was busy when.

For sessions run on Claude Managed Agents, in beta on the Claude API and Claude Platform on AWS, the Claude Console's session viewer lays this out already. Its timeline minimap is a zoomable overview of the session's activity over time, and in a multiagent session each thread gets a lane of its own. The developer zooms in on the slow stretch and selects a lane to view that thread. Selecting a mark on the minimap jumps straight to the event it stands for. Opening the viewer requires being a Developer or Admin.